Reaching six months as a Member of the Model Context Protocol (MCP) project does not automatically make someone a Maintainer, because promotion is a matter of discretion and the stated durations are only lower bounds. Going the other way, a person can be treated as an exception only if Core Maintainers approve it and a rationale is put in writing. These rules apply to the timelines of the MCP Contributor Ladder.